One agent at a bike-sharing operator talks to two services. GitHub takes its token in `Authorization`, and a dock-status service reads its key from a custom header, `X-Dock-Token`. The GitHub calls authenticate, while the dock-status service rejects the key.

On self-hosted Claude Managed Agents, the sandbox holds only placeholders for environment variable credentials, and the egress gateway (`cma-egress`) swaps real values into request headers. Its default covers `Authorization` and nothing else, so the placeholder in `X-Dock-Token` isn't replaced.

The setting that widens this is `egress.swap_header_names`. On the Docker Compose stack, the operator uses `CMA_EGRESS__SWAP_HEADER_NAMES` in the `.env` file instead. Either way, the list names `Authorization` together with the extra headers, so here it holds both `Authorization` and `X-Dock-Token`. No entry in this list makes the gateway fill in a URL or a request body.